To keep exploring code separate from changing it, some Claude Code teams hand the mapping of a subsystem to a second, read-only Claude instance, which records what it finds in a file. The main agent edits afterward with the complete picture available. Anthropic reported this practice on May 14, 2026, in "How Claude Code works in large codebases", noting that teams do it after their harness, the ecosystem around the model, is set up. The helper instance is called a subagent: it is isolated, has a context window of its own, and passes nothing back to its parent except the final result.